A university robotics club has been hand-writing functions so that Claude can open source files and look things up online. The members would rather define a coding helper once in Python and get those abilities ready-made.

Claude Managed Agents (beta) provides a pre-built agent toolset that lets an agent write code, read files, search the web and more. An agent is a reusable, versioned configuration. With a Python SDK client set up, one call creates it:

```python
agent = client.beta.agents.create(
    name="Coding Assistant",
    model="claude-opus-5-6",
    system="You are a helpful coding agent.",
    tools=[
        {"type": "agent_toolset_20260401"},
    ],
)
```

The single entry in `tools` grants the toolset, and `system` sets the persona. The club references the returned ID whenever it starts a session. Members who prefer the terminal can create agents with curl or the `ant` CLI instead.